The Claude API is a RESTful API served from `https://api.anthropic.com`. It is the interface through which a developer's own code uses Claude models and Claude Managed Agents, Anthropic's managed agent infrastructure. Two typical uses show its range: a program can send messages directly to Claude, or it can run agent sessions inside managed cloud sandboxes. Both kinds of work go to the same base URL.